Sachin Malhotra's article on scaling continuous integration (CI) at Anthropic, dated September 14, 2026, opened with figures on how much code the company produced. He reported that Anthropic engineers on average shipped 8x as much code per quarter as they did from 2021-2025. Claude authored 80% of that code, he wrote, and it also played a large role in reviewing and approving pull requests (PRs).